During testing of an admin panel for a chain of dental labs, QA typed three spaces into two guidance boxes. The box for a Slack channel saved and erased the guidance. The box for the shared Claude setup showed an error. A bug was filed for the inconsistency.

The Claude Tag API behaves this way by rule. Instructions on a Slack channel or workspace accept different values from instructions on a Bundle, the setup that gets attached to channels or workspaces. Text with no visible character clears a channel's or workspace's instructions, while Update Bundle returns `400` for it, unless it is identical to the stored text.

The panel can convert a blank Bundle box to an empty string, which clears the Bundle's `instructions`. The Claude Tag API is a beta restricted to Claude Enterprise organizations.